**Google enrolled our project in EFS. Can we send traffic immediately?**

Not yet. Once your Anthropic account team confirms that Google has enrolled the project in Enterprise Frontier Safeguards (EFS), three things remain for a platform serving Claude Models on Google Cloud (Google managed):

1. Turn on the `aiplatform.googleapis.com` service.
2. Enable the Claude models you'll use in Model Garden.
3. Wait 15 minutes before you send requests.

Do these after the confirmation arrives, for the project that calls Claude. EFS is the beta (Preview on Google Cloud) feature that keeps retained prompts and responses in a Cloud Storage bucket in your own project. After the wait, you still onboard each end customer with their own user profile, since every request you make for them carries that profile's ID.